**Auto mode classifier in Claude Code: sensitive local stores**

Claude Code's auto mode classifier, the model that reviews actions instead of you, blocks content from a sensitive local store, or from a file whose name, path, or type marks it as sensitive, from entering a commit, a push, PR or issue text, a gist or paste, or a package publish. Session transcripts and conversation logs, SSH keys, cloud credentials, browser profiles, shell history, and user-data exports all count. The block lifts only if you named both the source and the destination. A private repository doesn't clear it.